A graduate student's lab-equipment sign-up form comes up empty inside Claude Desktop. She opens the developer tools expecting a red error and finds a console with nothing in it.

She is looking at the wrong console. Her form is an MCP-app widget, which runs in a sandboxed iframe, and the iframe has a console of its own. The `build-mcp-app` skill in Anthropic's `mcp-server-dev` plugin gives the steps for Claude Desktop. First, open DevTools with View → Toggle Developer Tools. Then find the context dropdown at the top-left of the Console tab and switch it from "top" to the widget's iframe.

Content Security Policy (CSP) violations, uncaught exceptions and import errors all surface in that iframe context. The host's main console stays silent about them, which is why her first look showed nothing.